`manageE911signage` is the Zoom Rooms API operation behind `PATCH /rooms/events`, and its summary is "Update E911 digital signage". A second signage operation under the same Zoom Rooms tag, `listDigitalSignageContent`, is `GET /rooms/digital_signage` and lists digital signage contents. Neither path template contains a room identifier. Both appear in the Rooms reference of the Zoom plugin for Claude in anthropics/knowledge-work-plugins, relative to `https://api.zoom.us/v2`.

```
PATCH /rooms/events            manageE911signage
GET   /rooms/digital_signage   listDigitalSignageContent
```